**Who runs Claude Managed Agents on each cloud platform?**

Using Claude Managed Agents (beta) through a cloud platform leaves the service in the hands of either AWS or Anthropic, depending on which platform you choose. AWS is the operator for Amazon Bedrock. If you want a cloud platform where Anthropic is the operator, two qualify: Claude Platform on AWS, and Claude Models on Google Cloud (Anthropic managed).